Beyond user settings, `phone:write:admin` is associated with device and site administration APIs in Zoom Phone, according to the classic OAuth scopes reference in the Zoom plugin's oauth skill (anthropics/knowledge-work-plugins). Among them are Sync deskphones, Add a firmware update rule, Update firmware update rule, Update provision template of a device, Add a Zoom Room to a Zoom Phone, Assign phone numbers to a common area, Assign calling plans to a common area and Add an emergency service location.